**Q: We're shipping a Claude Managed Agents client in Python to real customers. Some of our custom tools wait for a human OK, and one can run for ten minutes. Which event loop should we build on?**

Build on the reference custom tool loop, the async one. It's the starting point for a client that real users depend on if a call can need approval or can take over 325 seconds. Either condition is enough, and your client meets both: approvals are involved, and ten minutes is 600 seconds.

The simple alternative, one `client.beta.sessions.events.stream(session.id)` loop on the beta API that branches on `evaluated_permission`, doesn't handle dropped streams or restarts. It also stops on a tool error or a failed send.